**I've been passing the session ID as the first argument after `ctx` to every session resource call in Go, so I assumed removing a file works the same way. Where does the resource ID go?**

Detaching swaps the positions. For Managed Agents (beta) in the Anthropic Go SDK, `Resources.Add` and `Resources.List` take the session ID positionally, but `Resources.Delete` takes the resource ID there. The session ID moves into the `SessionID` field of the params struct:

```go
if _, err := client.Beta.Sessions.Resources.Delete(ctx, resource.ID, anthropic.BetaSessionResourceDeleteParams{
    SessionID: session.ID,
}); err != nil {
    panic(err)
}
```

Here `resource.ID` is the `sesrsc_...` value returned when the file was attached to the session with `Resources.Add`. It is the ID of the session resource, so pass that value and not the uploaded file's `file.ID`.